**`EXTRACTION_PROMPT` in "Knowledge graph construction with Claude"**

`EXTRACTION_PROMPT` is the Python template that the Claude Cookbook guide "Knowledge graph construction with Claude" sends for each document. It places the text inside `<document>` tags, requests only central entities, asks for short verb-phrase predicates, and requires each relation to link two extracted entities.

```python
EXTRACTION_PROMPT = """Extract a knowledge graph from the document below.
<document>
{text}
</document>
Guidelines:
- Extract only entities that are central to what this document is about — skip incidental mentions.
- For each entity, write a one-sentence description grounded in this document. These descriptions are used later to disambiguate entities with similar names.
- Predicates should be short verb phrases ("commanded", "launched from", "part of").
- Every relation must connect two entities you extracted."""
```